**Project number or project ID for External Storage on Google Cloud**

When you tell the Anthropic Terraform provider which Google Cloud project holds your External Storage bucket, supply the project number. The project ID is the wrong value here. External Storage is a bucket in your organization's own cloud account, to which Anthropic writes inference data from each workspace it is attached to. The number goes in as a string, in the `project_number` attribute of the `provider_config.gcp` block on `anthropic_beta_external_storage`.

```terraform
provider_config = {
  gcp = {
    project_number = "<project number>"
  }
}
```